**Did anything get saved? Reasoning after a failed Slack settings call**

After a failure, what was saved depends on the cause. Instructions longer than 8,192 characters, or any other refused value, take the request's valid settings down with them; only the channel setup survives, if the request performed one. A clash with another change made mid-request is less definite: in most cases nothing was stored, but that isn't guaranteed. The Claude Tag API, in beta for Claude Enterprise organizations, can report such a clash as a `409` conflict error.